Giving a single person a custom role in a Claude Enterprise organization has to go through a group, since roles can't be attached straight to a member. The person needs to belong to a group that carries the role, and to have their role set to "Custom." An admin can link role and group from either side: from the group, during its creation or editing in Organization settings > Groups, or from the role, using its groups selector in Organization settings > Roles and then "Save role."